A developer at a small logistics firm heard from a colleague that agents could now hold on to information between runs, and she wanted to know whether it was something her team could try yet and what kind of account it required. The answer is in Anthropic's claude.com changelog. An entry dated April 23, 2026, titled "Memory is now available on Claude Managed Agents," announced that memory for Claude Managed Agents was available in public beta. The entry lists the account type as API, so it concerns teams like hers that build through the API. Memory here means that an agent built on Claude Managed Agents can keep what it learns in one session and use it in the next. She noted in her planning document that the feature was announced as a beta, with the date attached.